**Q: So `workspace_id` on API keys just moved to `scope.workspace_id` in Anthropic's Admin API? Find and replace, done?**

The values differ too, so review the logic. On API version `2026-10-21`, the list, retrieve and update responses under `/v1/organizations/api_keys` return `scope` and omit `workspace_id`, with no error to flag it.

For a key tied to a workspace, `scope.workspace_id` is that workspace's real ID, including when it is the Default Workspace (where `2023-06-01` returned `null`). A key that covers all workspaces has no `workspace_id` at all:

```json
{"scope": {"type": "organization"}}
```

Your code has to handle that missing field. Exclude the request side from the replace, since the API key list's `workspace_id` filter is unchanged. Newer SDK and `ant` CLI releases send `2026-10-21` by default.